# Two Views of the Observability Agent Compared

Recipe 02 of the Claude Agent SDK recipes in Anthropic's `claude-cookbooks` repository, the Observability Agent, is described by two diagrams. One is an architecture diagram of components, and the other is a communication flow diagram of messages in order.

| Aspect | Architecture diagram | Communication flow diagram |
|---|---|---|
| What it shows | Which component connects to which | The sequence of messages for one query |
| The user's role | Talks to the agent | Sends a query about a repository and is shown the answer |
| What the agent connects to | A GitHub MCP Server and a set of tools | The GitHub MCP server only |
| WebSearch and Read | Both shown under Tools | Not shown |

The architecture view covers the agent's full reach. Alongside the GitHub MCP Server, the component through which the agent obtains GitHub data, the agent has WebSearch and Read, the second of which reads files.

The flow view narrows to the GitHub path and adds order. After the user's query arrives, the agent connects to the MCP server via Docker and requests data. The server fetches that information from the GitHub API and hands the results to the agent, which then displays the answer to the user.

This second view also settles who exchanges messages with GitHub. The MCP server stands between the agent and the API, so the fetch request leaves from the server and the returned data arrives at the server. The agent's own exchanges in that flow are with the user on one side and the MCP server on the other.